A quiet market is an acceptable finding and no reason to halt prospecting. If research into competitors and demand turns up nothing material, three lines saying so are enough before work moves on. Either way the owner sees the market read and is asked just one thing, namely whether it alters who should be targeted. Claude is given these instructions at the end of the first step of grow-pipeline, a skill in Anthropic's Small Business plugin.